**Q: Adding an order lookup tool to my Claude bot. Where do parameter types go, and how do I mark one as mandatory?**

Both belong in `input_schema`. A client-side tool for the Claude API, meaning one that your application executes, is an object with three keys: `name`, `description` and `input_schema`. The schema has `"type": "object"` and a `properties` map, where each parameter gets its own `type`, such as `"string"` or `"integer"`, and its own `description`. Mandatory parameters are listed by name in `required`, which sits next to `properties`. In Python:

```python
TOOLS = [
    {
        "name": "get_order_status",
        "description": "Look up the shipping status of an order.",
        "input_schema": {
            "type": "object",
            "properties": {
                "order_id": {"type": "string", "description": "The ID of the order."},
            },
            "required": ["order_id"],
        },
    }
]
```